5,000, 10,000, and 20,000 requests per minute are the ceilings for measuring prompts on the Claude API, and they belong to the Start, Build, and Scale usage tiers respectively. A job that sizes many prompts pays nothing for these calls but has to stay under its tier's figure, or ask for a higher limit. The feature these numbers govern is token counting, reached through `messages/count_tokens`.